**"Not reported in this document" in the Haiku sub-agent sample run**

"Not reported in this document" was the answer a Claude Haiku 5.5 sub-agent gave in the sample run of the Claude Cookbook recipe "Using Haiku as a sub-agent" (published March 13, 2024). It appeared under key contributors to changes in net sales for Apple's Q1 FY2023 statement. The sub-agent explained that the statements held no management discussion and analysis (MD&A), the commentary that explains what drove sales changes. Claude Opus 5.5 preserved the gap in its final answer, cautioning that the contributors it listed were derived from reported category and segment figures, not from reasons stated by management.